`status: truncated` marks a result row in a Claude API eval whose response hit `max_tokens`. It accompanies `stop_reason`, which belongs on every row that produced output. The marker changes how the row is treated in reporting: the clipped answer is still counted and still shown, but it is not averaged into the score as a wrong answer. Both fields apply to attempts that did return output, as opposed to attempts that never produced anything scorable.